Claude Managed Agents, Anthropic's suite of APIs for building and deploying agents, separates the parts of an agent's setup. The agent loop runs on a different server from the sandbox, which is the isolated environment where the work happens. Credentials, meaning passwords and access keys, are held in a separate vault, so the agent never sees them.